A shell command that Claude runs in Claude Code may succeed at creating files in your project yet fail when it tries to save something directly in your home folder. That pattern matches the default write access of Bash sandboxing, the feature that runs Claude's commands under operating system limits. With it on, commands are allowed to write to the folder Claude Code was started in and to a temporary folder Claude Code sets up, while writes elsewhere can fail.